**What's the call for pulling down a specific version of a Skill?**

*Writing a small backup script. It'll run against the Claude API first and our Microsoft Foundry deployment later.*

The skill version download endpoint is this one, with the Skill's ID and the version in the path:

```
GET /v1/skills/{skill_id}/versions/{version}/content
```

The second half of your plan has a problem, though. Microsoft Foundry does not support this endpoint, even on Hosted on Anthropic deployments, which are the only Foundry deployments that support Agent Skills. Skills themselves are available there through the Messages API with all models, but your script can't use this call on Foundry to download a version. Keep your own copy of the Skill files for that platform.